**If I drop the effort level on a Claude API agent, what will look different in the transcripts?**

Expect three visible changes. Claude issues fewer tool calls and consolidates them, so related work is packed into a smaller number of calls. It writes less preamble, the introductory text before an action. Its confirmations after an action are terser.

The control is the effort parameter, set as `output_config: {effort: ...}`, which trades thoroughness against token efficiency. These changes are the efficiency side of that trade, so lowering effort affects the agent's tool use as well as the length of its prose. For a task where correctness matters more than cost, go the other way and use `max`. Confirm that your model supports effort.